When Claude API tool calls come back invalid, for instance with a required parameter absent, you can report the error or write richer tool descriptions. If what you want is for the inputs Claude passes to a tool to follow the schema you wrote, add `strict: true` to the tool definitions. That setting enables the feature named strict tool use.